**Q: We route some turns of a conversation to a different Claude model, and I've filed a bug against our history builder because thinking blocks get dropped. Fair?**

That depends on the `reason` in `input_transformations`, the Messages API response array returned with the beta header `thinking-binding-controls-2026-08-01`.

`model_binding_mismatch` means the conversation switched to a model that cannot read that thinking block. It is not a bug in your code, so the history builder is cleared for those entries.

`prefix_binding_mismatch` is the one that implicates it: your harness changed history it had already sent. On models with preserved thinking, such as Claude Fable 5.2 or Claude Mythos 5.1, typical causes are truncation, a re-rendered system prompt or a tool list that grew between requests. Keep the ticket only if this reason appears.